**Q: We haven't got a plant profile yet, and some mornings not every shift is in the data. Does the short page from morning-plant-pulse warn us about either of those?**

It flags both in the freshness line, the third part of the short Operations page in the Claude for Manufacturing plugin. That part is a single line, not a table, unless sources disagree. With no plant profile, the line ends "Times are plant local, assumed <zone>; no plant profile." so the assumed time zone is named. When the day holds fewer shifts than most days, the line says "Not a complete plant day: …" and gives the shifts that are in.